**Editing a runbook draft: four lines about EFS that needed correction**

A teammate drafted an internal runbook for Enterprise Frontier Safeguards (EFS), which is in beta on Claude Platform on AWS. The reviewer marked these lines.

> "Admins need only `aws-external-anthropic` actions in our custom policy."

Add two AWS STS actions, `sts:GetWebIdentityToken` and `sts:TagGetWebIdentityToken`. Every custom policy for EFS setup has to grant them. An admin who uses `AnthropicFullAccess` has them already.

> "If **Cases, transcripts** says **Not copied to your storage**, open a ticket with Anthropic."

We handle this one ourselves. Go to platform.claude.com/data-controls/retention for the workspace, set **Safety Case and Transcript storage** (where Transcripts and Safety Cases are sent for our team to read) to our bucket, then click **Save**.

> "If that entry shows the wrong bucket, reselect and continue."

This line has the opposite error. When **Cases, transcripts**, found under **Data retention** on the Workspaces page, names another bucket or isn't there at all, contact the Anthropic account team before sending real traffic. The draft also omits the other case for the account team: a Sealed Safety Data bucket that already receives data from another workspace, where new objects can't show that our change took effect.

> "Alert when `Encrypt` and `Decrypt` calls on our key fall below the request count."

Remove the alert. Once a customer-managed key is in effect, CloudTrail does show such calls, yet there isn't one for each request. Review identity instead: calls made outside our team should have `userIdentity.invokedBy` equal to `aws-external-anthropic.amazonaws.com`, the service principal permitted by the key policy.